**The ping check for self-hosted Claude Managed Agents sandboxes**

The ping check tests whether a Kubernetes cluster blocks pings between the sandbox pods of self-hosted Claude Managed Agents. Start by listing pods and addresses:

```bash
kubectl -n cma get pods -l anthropic.com/role=sandbox -o wide
```

Choose two running pods where no session has run a command. To get them if needed, start two sessions of an agent without tools and send a message to each. Then ping one from the other:

```bash
kubectl -n cma exec <first-pod-name> -c worker -- ping -c 2 -W 2 <second-pod-address>
```

`100% packet loss` means pings are blocked. A different error is inconclusive, so fix it and test again.